An OAuth access token with the `org:admin` scope and a name slug are enough to add a service account (a named workload identity) to a Claude API organization from the shell. The token goes in the `Authorization: Bearer` header, where an Admin API key would be refused, and `anthropic-version` may be sent or omitted.

```bash
curl https://api.anthropic.com/v1/organizations/service_accounts -H 'Content-Type: application/json' -H 'anthropic-version: 2026-10-21' -H "Authorization: Bearer $ANTHROPIC_API_KEY" -d '{"name": "ci-deploy-bot"}'
```

Here `$ANTHROPIC_API_KEY` must hold that OAuth token. The curl command invokes the Create Service Account endpoint, `POST /v1/organizations/service_accounts`.